# Troubleshooting: the custom OpenTelemetry collector for Claude for M365 receives nothing

**Symptom.** You set `otlp_endpoint`, the collector's base URL, for the Claude add-ins in Excel, PowerPoint, Word, or Outlook, and no telemetry arrives. The task pane shows no error.

## Cause 1: the add-in refused the address

Open the task pane's browser console and look for a single warning that begins:

```text
[claude] Telemetry collector not used
```

A refusal displays nothing in the task pane itself. While the refused address is in force, traces and logs go nowhere, neither to your collector nor to Anthropic, and your configured headers are not sent. Metrics and usage events bound for Anthropic continue as before. They record that an address was refused and leave the address out. Correct the address.

## Cause 2: the collector is on a private IP address

The add-in is served from the public internet, so a browser can refuse its requests to a host in a private range such as `10.0.0.0/8`. Use the browser's developer tools to confirm whether exports arrive. If they do not, move the collector to a public IP address, or place a relay to it there. You can still restrict access with a firewall, which should require the authentication header you set with `otlp_headers`.

## Cause 3: the settings were not read

This cause applies only to a collector set in the Claude admin console of a Claude Enterprise organization. Until the add-in gets its settings from the console, it sends traces and diagnostic logs to Anthropic's collector, passing them through an allowlist filter that removes prompt and tool content. Your collector gets none of them. When the first read and all three retries fail, that routing continues until a later read succeeds, usually at the add-in's next load.